**I figured skills are opt-in in the Claude Agent SDK, so leaving out the `skills` option keeps them all disabled. Right?**

It's the opposite. When you omit the `skills` option from `query()`, the Agent Skills that the SDK discovers are enabled by default, and the Skill tool, which Claude uses to invoke them, is available. This matches how the Claude Code CLI behaves. Since default options load the user and project setting sources, skills in places like `~/.claude/skills/` and `<cwd>/.claude/skills/` are open to Claude without extra configuration.

If you want Claude to invoke no skills in the main conversation, say so explicitly by passing `[]`, for example `skills: []` in TypeScript or `skills=[]` in Python. A list of names allows only those skills.